Federating Okta to the Claude API is one of the supported uses of Workload Identity Federation (WIF), the Claude Platform feature for authenticating workloads with short-lived identity tokens. The identities involved are Okta service application identities. An organization that manages its service applications in Okta can have those identities authenticate to the Claude API, with Okta acting as the identity provider that issues the token. The setup rests on the general WIF concepts of service accounts, federation issuers and federation rules.